A technical writer has built up dozens of skills in Claude Code. Lately Claude picks her everyday ones on its own but seems to overlook a release-notes skill she rarely uses.

The cause is likely the size limit on the skill listing. On each turn Claude sees a list of your skills with their descriptions, and Claude Code limits that list to a share of the context window. Once the list goes over the limit, every skill's name stays, but the descriptions of the least-used skills are dropped. Claude can still invoke those skills, yet it is less likely to choose one unprompted. The `skillListingBudgetFraction` setting sets the share, and raising it keeps more descriptions visible at the cost of more context per turn.